**Q: I assume fetching one Zoom Mail filter and listing all my filters fall under separate scopes. Is that right?**

That is right. In the Zoom plugin's `granular-scopes.md` file, part of Anthropic's knowledge-work-plugins repository, "Get the specified email filter" is paired with `email:read:setting_filter`, while "List email filters" is paired with `email:read:list_setting_filters`.

The other two filter endpoints are creation and deletion. Creating an email filter maps to `email:write:setting_filter`, and deleting a specified filter maps to `email:delete:setting_filter`. Every one of these four OAuth scopes is also listed with an `:admin` suffix, which gives `email:write:setting_filter:admin`, `email:read:setting_filter:admin`, `email:delete:setting_filter:admin` and `email:read:list_setting_filters:admin`.